Defining tools inline and pinning an MCP (Model Context Protocol) tool list gained support in the Anthropic CLI (`ant`) on 2026-09-22, in a release 1.35.0 entry that carried a beta label. Signed compaction blocks had appeared shortly before, on 2026-09-15 in release 1.33.0, also in beta. They came with a new parameter named `compaction`.